After lunch, a developer at an esports tournament platform notices that the connection she created that morning for a private match-results MCP server sits under the team's "sandbox" workspace. She meant it for "production" and does not remember being asked.

MCP tunnels on Claude Platform, a research preview for routing traffic to MCP servers in a private network, are workspace-scoped. A tunnel created on the **MCP tunnels** page of the Claude Console (`platform.claude.com/workspaces/default/resources/mcp-tunnels`) belongs to whichever workspace is currently selected in the Console. That morning the sidebar showed "sandbox."

To get a tunnel in the intended place, she selects "production" in the workspace picker in the sidebar and only then clicks **New tunnel**. Archiving the stray tunnel, like creating the new one, takes the admin role in the organization.